Fallback credit reaches eight of its ten supported models on Claude Platform on AWS: Claude Fable 5.2, Claude Fable 5.1, Claude Fable 5, Claude Opus 5.6, Claude Opus 5.5, Claude Opus 5, Claude Sonnet 5.6 and Claude Sonnet 5.5. The two left off are Claude Mythos 5.2 and Claude Mythos 5.1. The feature is a Messages API beta in which a refusal returns a token that reduces the cost of retrying on another model.